# Using an enterprise IdP sign-in to authorize an MCP server

To reach an MCP server by way of an enterprise identity provider (IdP), the MCP Inspector turns your IdP login into a credential that a second server accepts. That credential is an ID-JAG: the Inspector obtains it in exchange for the sign-in, addresses it to the resource authorization server's advertised issuer as its audience, and redeems it at that same authorization server. The IdP itself is set up in Client Settings. This flow is called enterprise-managed authorization, and you enable it for an individual server with `oauth.enterpriseManaged`.